Someone on the team that wrote the `launch-your-agent` skill thinks up a clever agent concept of their own and wants to show it to founders among the sample ideas offered during the interview. The skill's sourcing rule, set in the CLAUDE.md of anthropics/launch-your-agent, keeps it off that list. Only officially grounded examples may appear in the interview menu. The examples bank, at `.claude/skills/launch-your-agent/references/examples-bank.md`, holds sourced-only archetypes, each traced to an official cookbook or doc. The project's own ideas have a separate home in the same file: §5, the other-ideas backlog. The new concept therefore goes into §5 and stays out of the menu that a founder sees when deciding what to build on Claude Managed Agents.